**Why a reviewer can't accept a plugin request yet in Claude**

A security scan that is still pending, has failed, or couldn't run blocks acceptance of a member's plugin publish request in a Claude Team or Enterprise organization. The normal review goes like this: open the request to see what was submitted, decide between accepting it and selecting **Deny**, and on acceptance pick the plugin's availability. The choice that those scan states make unselectable is **Approve**.